**How to give a Claude Managed Agents agent a GitHub MCP server in Python**

These steps use the Python SDK and Claude Managed Agents (beta) to connect a Model Context Protocol (MCP) server, which exposes external tools to an agent. They apply to platforms that use server URLs. On Amazon Bedrock, AgentCore Gateways replace those URLs.

1. Add the server to `mcp_servers`. Three fields are required: `type`, which must be `"url"`; `name`, 1–255 characters and unique within the agent; and `url`, the remote server's endpoint, at most 2,048 characters.
2. Add an `mcp_toolset` entry to `tools`, and copy the server's `name` into its `mcp_server_name`.
3. Leave tokens out. Credentials arrive later, when a session references a preregistered vault.

```python
agent = client.beta.agents.create(
    name="GitHub Assistant",
    model="claude-opus-5-6",
    mcp_servers=[
        {
            "type": "url",
            "name": "github",
            "url": "https://api.githubcopilot.com/mcp/",
        },
    ],
    tools=[
        {"type": "agent_toolset_20260401"},
        {"type": "mcp_toolset", "mcp_server_name": "github"},
    ],
)
```

The agent above gets both the built-in agent toolset and the GitHub server's tools. The string `github` links the two arrays, and it also appears on MCP tool events in the session event stream, so pick a name that you will recognize there.

Expect approval requests once a session runs. An `mcp_toolset` starts with the permission policy `always_ask`, under which a user has to approve each tool call before it goes ahead. Set `permission_policy` if you want different behavior.